**The rule 4 hook message in the secure-api-review example**

In Claude Academy's secure-api-review example, a Claude Code hook checks an insurer's endpoint files after each edit. Its failure message has two parts. The first line names the broken rule, and the second gives the file, the line number and the field. After an edit that logs a customer's name, Claude sees this output and can fix the line:

```text
secure-api-review rule 4: a pii field reaches a log or an error message.
claims-api/routes/status.py:10: policy_holder_name
```